**Is it true that once I hook Copilot Money up to Claude, I can just ask things like what I spent eating out last month?**

That's right. After the Copilot Money connector is connected to Claude, you can ask questions and get answers pulled from your own Copilot Money data. Dining spend for last month is one of the examples Copilot Money gives. The others are which subscriptions renewed this week, how you're tracking against your budget, and how your net worth is trending. In each case the answer comes from the data held in your Copilot Money account.